Exact PDF coordinates for a non-fillable form's text, lines and checkboxes are collected by Anthropic's pdf skill in a file named form_structure.json. Text elements appear under `labels` with x0, top, x1 and bottom measured in PDF points. Small square rectangles appear under `checkboxes` with their center coordinates. Horizontal lines that mark off rows appear under `lines`, and the row top and bottom positions computed from them appear under `row_boundaries`. The script in anthropics/skills that produces the file is run like this:

```
python scripts/extract_form_structure.py <input.pdf> form_structure.json
```